**Connecting a plugin to a token-authenticated REST MCP endpoint**

When a Model Context Protocol (MCP) server is RESTful and answers standard HTTP requests, a Claude Code plugin points at it with a `url` and supplies credentials in `headers`:

```json
{
  "api": {
    "type": "http",
    "url": "https://api.example.com/mcp",
    "headers": {
      "Authorization": "Bearer ${API_TOKEN}",
      "Content-Type": "application/json",
      "X-API-Version": "2024-01-01"
    }
  }
}
```

Without authentication, the entry needs only `type` and `url`. The plugin-dev plugin's mcp-integration reference calls this the HTTP (REST API) server type.